# How to roll out required Bash sandboxing for Claude Code on a mixed fleet

Bash sandboxing puts operating-system limits on the shell commands Claude runs in Claude Code. These steps require it through managed settings when developers use macOS, Linux and Windows.

**1. Pick a Windows plan first.** One option is moving Windows developers to Claude Code installed in WSL2. The other is skipping Windows by sending the policy through MDM or a `managed-settings.json` file to macOS and Linux computers only. With server-managed settings, choose WSL2, since native Windows computers receive those settings too.

**2. Install packages.** Linux and WSL2 computers need `bubblewrap` and `socat`. The policy below makes Claude Code exit at startup where either is missing, and on native Windows.

**3. Adapt the policy.** Swap in your own hosts, credential paths and variables.

```json
{
  "sandbox": {
    "enabled": true,
    "failIfUnavailable": true,
    "allowUnsandboxedCommands": false,
    "autoAllowBashIfSandboxed": false,
    "enableWeakerNestedSandbox": false,
    "enableWeakerNetworkIsolation": false,
    "allowAppleEvents": false,
    "allowNestedUserNamespaces": false,
    "allowNewRepositories": false,
    "filesystem": { "disabled": false },
    "network": {
      "allowManagedDomainsOnly": true,
      "allowedDomains": ["git.example.com", "packages.example.com"],
      "allowAllUnixSockets": false,
      "allowLocalBinding": false
    },
    "credentials": {
      "files": [
        { "path": "~/.aws/credentials", "mode": "deny" },
        { "path": "~/.ssh", "mode": "deny" }
      ],
      "envVars": [{ "name": "GITHUB_TOKEN", "mode": "deny" }]
    }
  }
}
```

As written, it requires sandboxing, allows the two listed hosts, and denies two credential paths plus `GITHUB_TOKEN`. With `allowUnsandboxedCommands` at `false`, Claude Code ignores Claude when it asks to run a command unsandboxed.

**4. Deploy to one test computer per platform.** Run `/status` at the Claude Code prompt and confirm that the `Setting sources` line lists `Enterprise managed settings`. Then try the programs your teams use.

Developers can still exclude commands with `excludedCommands`, some tools and commands run unsandboxed under the policy, and the sandbox is not a security boundary.